**Q: Is there a social media scheduler I can add to Claude?**

Yes. Claude's marketplace lists one under the name "Typefully - Social Media Scheduler," at claude.com/marketplace/plugins/typefully. The listing's short description reads: "Social media scheduler for great writing on X (Twitter), LinkedIn, Substack, Threads, Bluesky, and Mastodon." That makes six platforms in all. The page has an "Add to Claude" option, which opens in a new tab. Once Typefully is connected, the listing says, a user can ask Claude to draft posts, schedule them, or publish them on those networks.